A student who guessed or hedged on policy and theory questions about a case is advised to go back to the dissent and read it again. The reason offered is that the dissent is usually where policy questions come from. That claim and the advice are made by the `cold-call-prep` skill, in the summary Claude writes after a drill, within the Law Student plugin of Anthropic's claude-for-legal repository.